Reading his service's logs, a backend engineer spotted a kind of helper agent he had never switched on. His application uses the TypeScript Claude Agent SDK, and he wants it to delegate work the way it did before the upgrade while he retests it.

What he saw were fork subagents, identified by `subagent_type: "fork"`. Version 0.3.302 turned them on by default in SDK sessions, matching how they already worked in the terminal. The `run_in_background` option was still offered after that change, so it did not disappear when forks arrived.

One environment variable turns fork subagents off. He sets it to zero for his SDK sessions:

```bash
CLAUDE_CODE_FORK_SUBAGENT=0
```

Leaving the variable unset on 0.3.302 keeps forks available, because on is the default in that version.